Updating borrowers is one of the tasks that a loan officer can do in an nCino mortgage pipeline through conversation with Claude, and the tool whose name matches it is `ncino_mortgage_update_loan_borrower`. Three more tools are named for creating, getting and listing a loan's borrowers (`ncino_mortgage_create_loan_borrower`, `ncino_mortgage_get_loan_borrower`, `ncino_mortgage_list_loan_borrowers`), and one for a borrower welcome email (`ncino_mortgage_send_borrower_welcome_email`). The five are the borrower tools of nCino Mortgage LO MCP in the Claude marketplace.